**New events with no visible trigger after a run closes**

A stream from Claude Managed Agents (beta) shows a dynamic workflow run ending, followed by agent events that no message seems to have prompted. The cause is off the stream: the server sent the agent the run's ending notice, which is not an event. What the client sees is the agent's resulting turn, and that turn can launch another run, so open runs must be rechecked. This sequence follows every `workflow_run.status_ended`, except where archiving or terminating the session ended the run.